The head of a small marketing agency is nervous about letting an AI assistant near a client's mailing account. He pictures an unfinished newsletter going out to the whole audience, or a contact list disappearing after a misread request.

The client uses Brevo, and the Brevo listing in the Claude marketplace speaks to both worries. It states: "Claude will never send or schedule email campaigns, and will never delete anything on your behalf." The first promise covers email campaigns, both immediate sending and scheduling for later. The second covers deletion of anything.

What Claude can do through the Brevo connection is analyze campaigns, look up contacts and segments, and create templates and drafts. Those drafts are saved to the Brevo account for a person to review, so sending or scheduling an email campaign stays with the agency's staff.